**Organization webhooks: encryption key events**

Organization webhooks, a beta feature of Claude Platform, gained a pair of event types on November 16, 2026, both about customer-managed encryption keys. Anthropic sends `external_key.failed` when the organization's key management service keeps refusing such a key. It sends `external_key.recovered` once the key works again. The first event marks ongoing refusals, and the second marks their end.